**Q: I administer Claude Code for my team. Can I stop the CLI from starting until it has pulled our latest managed settings from the server?**

Yes. Claude Code 2.1.92, released April 4, 2026, added a policy setting named `forceRemoteSettingsRefresh` for this purpose. With the setting in place, the Claude Code CLI blocked startup until it had freshly fetched the remote managed settings, meaning the settings it retrieves remotely for your organization.

The behavior was fail-closed: if the fetch failed, the CLI exited instead of starting. Weigh that before you turn it on, because a developer whose fetch fails does not get a session at all. Running `claude --version` shows whether a machine has 2.1.92 or later.